"Important considerations before enabling single sign-on (SSO) and JIT/SCIM provisioning" is a Claude Help Center article on what to review ahead of turning these features on for a team. Its scope covers both single sign-on and provisioning through JIT or SCIM. The article is the first one listed in the "Identity management (SSO, JIT, SCIM)" collection, and it is separate from the articles that describe the setup itself.